**Have similar changes come before incidents?**

Someone who has just modified authentication code or a database migration file may want to know whether comparable edits preceded incidents within the last 90 days. Answering that involves finding structural risk signals in the diff and matching them against the patterns of earlier incidents in PagerDuty. Running `/risk-score` after the modification does both steps. The command comes from PagerDuty's plugin, PagerDuty Pre-Commit Risk Score.